**How widget copies learn each other's keys**

For older copies of an MCP App widget in Claude to step aside, the copies have to trade their IDs and election keys (`orderKey` and `seq`). They do so over a browser `BroadcastChannel` with a shared name such as `"my-app-cart-supersede"`. An arriving widget posts two messages in a row, `{ type: "hello", instanceId, orderKey, seq }` and then `{ type: "born", instanceId, orderKey, seq }`, from a function named `announce()`. Siblings respond to the greeting inside their TypeScript message handler, and that response has the type `born`:

```ts
if (msg.type === "hello") {
  channel.postMessage({ type: "born", instanceId, orderKey, seq });
}
```